"It should have been gone yesterday," a help desk technician says, looking at an old coding session that still appears on an analyst's computer. The organization set a time limit for keeping Code sessions, and this one has passed it.

In a third-party (3P) deployment of Claude Desktop, this can be the expected behavior of session retention, which governs how long Code sessions are kept. Claude Desktop v18.19841.1 (2026-12-01) changed retention to keep a Code session past its retention period when the session's conversation history can't be cleaned up. The app then tries again about a day later, or sooner if the app restarts.

The technician can therefore wait about a day and check again, or have the analyst restart Claude Desktop to bring the next attempt forward.